**Sampling and roots are deprecated in MCP `2026-07-28`**

Sampling requests and roots requests in the Model Context Protocol (MCP) are delivered via `InputRequiredResult`, the reply that a server uses to request input from the client. Elicitation travels the same way. As of protocol version `2026-07-28`, however, both sampling and roots are deprecated, and they should not be used in new implementations.